**We want Claude to keep refining a spreadsheet until it meets our standard, without someone nudging it each turn. Does Claude Managed Agents do that, or do we build the retry loop ourselves?**

The loop is built in, under the name outcomes. An outcome turns a Managed Agents session (beta) from a conversation into a piece of work. You describe what "done" looks like in a rubric, which is a list of gradeable criteria. The harness then cycles for you: the agent iterates, a grader scores the result, and the agent revises. Three things end the cycle: the artifact meets the rubric, the loop hits `max_iterations`, or the outcome is interrupted. For your spreadsheet, write the standard down as criteria and send it in a `user.define_outcome` event.